The next-steps plugin, which lists up to three suggested prompts above the input box after each turn, is operated with number keys or the mouse. From an empty prompt box, pressing `1`, `2` or `3` writes the matching suggestion into the box as a draft, and clicking a suggestion does the same. The user can then edit the draft and presses Enter to send it. Pressing `0` dismisses the suggestions.

```
next:
  1: run the tests you just wrote
  2: do the same for the settings page
  3: /code-review high
  0: dismiss
```